A gateway that receives traffic from Claude Tag should expect some `jti` values in identity tokens to repeat while others are new. New values appear partly because a busy session can have many tokens in use at once. Repeats come from token reuse: for one session's requests to one gateway, Claude presents a token again until the gateway answers 401 to it or about five minutes, half its lifetime, have passed. That timing is current behavior and may change.